Message threads on the Claude API reduce time to first token (TTFT), the wait before the first output arrives, as the client measures it. The gain applies to every call after the first one in a conversation. Each of those later calls sends only its new messages, where an unthreaded call uploads the entire conversation again and the API handles all of it before the model starts.